To make Amazon Bedrock block models that would store requests or responses on the `bedrock-runtime` endpoint, give the account the retention mode `none`. A company offering zero data retention (ZDR) to end customers does this in every AWS region it uses, limited to accounts with ZDR. Leave the mode alone if the account serves Claude Fable, because `none` can block it; ask your Anthropic account team instead. The AWS CLI command that makes the change is:

```bash
aws bedrock put-account-data-retention --mode none --region us-east-1
```